An operator named Farid is puzzled: his cron job kept touching the marker file every minute, the database migration was still running, and the runner let the Claude Code session go anyway.

A `--hold-idle-file` hold on a Claude Code self-hosted runner (v2.1.311 or later; public beta on Team and Enterprise plans) keeps an idle session while the host touches a file, but it can end even while the file keeps changing. Cases include:

- **Past the cap**: `--max-hold-min` runs out. To hold longer, Farid raises it.
- **Forced releases**: a limit set with `--retire-at`, `--defer-shutdown-max-min`, or `--kill-session-after-min` arrives. To hold longer, he sets a later limit.

He checks the runner's start command for these flags and compares their values with the length of the migration.